To let an agent see both halves of a wedding-seating planner, its developer has been copying the browser app and the API server into one throwaway GitHub project before every run. Claude Managed Agents makes the copy unnecessary, because one session can mount multiple GitHub repositories. In the Java SDK each repository is its own `BetaManagedAgentsGitHubRepositoryResourceParams`, with a separate `url`, `mountPath` and `authorizationToken`:

```java
var resources = List.of(
    SessionCreateParams.Resource.ofGitHubRepository(BetaManagedAgentsGitHubRepositoryResourceParams.builder()
        .url("https://github.com/org/frontend")
        .mountPath("/workspace/frontend")
        .authorizationToken("ghp_your_github_token")
        .build()),
    SessionCreateParams.Resource.ofGitHubRepository(BetaManagedAgentsGitHubRepositoryResourceParams.builder()
        .url("https://github.com/org/backend")
        .mountPath("/workspace/backend")
        .authorizationToken("ghp_your_github_token")
        .build()));
```

The browser app is described for mounting at `/workspace/frontend` and the server at `/workspace/backend`. Both entries use the same token value here, yet each sets it individually. Sessions are created through `client.beta().sessions().create(...)`, in the SDK's beta namespace.